A licensing negotiator cares about a stricter outcome than the trial's own primary endpoint and wants the forecast to use his bar. In Anthropic's Clinical Trial Forecast skill, he writes that definition in question.md, the file holding his request. The forecast_scope.md prompt has Claude copy it verbatim into `success_definition` under `simulation` in project.json. Without a stated definition, the default applies:

```json
"success_definition": "the trial meets its primary endpoint(s) per the pre-specified analysis"
```

The `simulation` field holds two more items. `target_description` gives the trial to simulate in a line, taken from the registry record: design, arms, N, primary endpoint and timepoint. `considerations` lists 3-8 specific things the parameter sheet must weigh for this trial, for example a change of population or dose between phases, or a co-primary endpoint.